A warehouse assistant has been chatting with a shift manager, who now asks it to look up stock levels across several sites. The developer wants the SDK's beta tool runner to handle the tool calls inside the ongoing conversation instead of starting a separate one. The chat already runs on the SDK helper for message threads, a Claude API beta (header `message-threads-2026-08-12`) that keeps a conversation on the server and sends only new messages.

The helper can create a tool runner on that same thread:

- Python: `thread.tool_runner()`
- TypeScript and Java: `thread.toolRunner()`
- C#: `thread.ToolRunner(tools)`
- Go: `thread.NewToolRunner(tools)`
- PHP: `$thread->toolRunner()`
- Ruby: `thread.tool_runner`

C# and Go take the tools as an argument, while the call in the other languages has none.